**We turned Claude off for Workspace A in our Grid. That covers the channel A shares with Workspace B too, doesn't it?**

It might not. In a Slack channel shared across Enterprise Grid workspaces, Claude can be on because it's turned on for the same channel under another workspace, which here would be Workspace B. Reading the channel under Workspace A through the Claude Tag API (beta, Claude Enterprise organizations only) therefore doesn't settle whether Claude is on there. Check how the channel is configured under each workspace that shares it. A second gap affects the same channels: Claude might use only your Slack defaults, the organization-wide values set in claude.ai, regardless of what the API returns.